`language` is a string setting in Claude Code that makes Claude respond in a language other than English by default. It works in any settings file: user, project, local or managed. Claude Code hands the value to Claude verbatim as an instruction to always respond in that language, so responses have no fixed list and any language name Claude can read works. The value isn't validated, which means a misspelled name produces no error and reaches Claude as written.

```json
{
  "language": "japanese"
}
```